# Forum answer: "My plant-diagnosis bot has too many photos in its history"

**The question.** A developer runs a gardening assistant on Claude Fable 5.2 through the Claude API. Users attach leaf photos, and a tool fetches reference pictures. To stay small, the app deletes the oldest image on each request, and the model's earlier reasoning keeps disappearing.

**The answer.** Claude Fable 5.2 has preserved thinking: each `thinking` block is checked against everything sent before it. Deleting an old photo changes that history, which costs the reasoning after the deletion point or fails the request. Work through the options in this order.

1. Downscale every photo when it arrives, before its first request, so that keeping all of them is affordable. No other option is free of loss.
2. Put the fetched reference pictures inside the `tool_result` of the tool that fetched them. Server-side context editing can clear old tool results with no client edit. Nothing on the server prunes an image in a plain user turn, which is where your users' photos sit.
3. Cap the user photos on the client only if you cannot avoid it. Compute what to strip as a deterministic function of the append-only history, and cut down to the cap minus a headroom, so that you cross the cap once every N photos and not on each request. Each crossing is still an edit, and the reasoning after it is lost.

**Follow-up: "Would the Files API help?"** It solves a different problem. If your app downloads a picture from its URL again on each turn, or encodes an upload again, the bytes can change and break the check; a `file_id` reference prevents that. The image still costs the same tokens, so `file_id` is no substitute for a cap.